**Mapping page labels to `status` strings**

*I'm building a lookup from what admins pick on the Security posture page to what the Compliance API Activity Feed sends. What are the pairs? Some of my events have no `status` at all.*

On an `org_security_control_attestation_updated` activity, `status` is the attestation's value:

| On the page | `status` |
| --- | --- |
| Completed | `completed` |
| Accepted risk | `accepted_risk` |
| Attested as Failed | `control_failed` |

One label shares a string with another: on an information-only control, the value Reviewed is recorded as `completed`. The feed does not say which kind of control an attestation is for, so the activity alone won't separate the two.

The events without `status` are attestations that were cleared, where the field is absent. Handle a `null` there the same way.